# Questions about where Anthropic's directory reads a plugin from

A plugin submission in the developer portal at claude.ai/directory/manage points at a GitHub repository, a folder in it, and a tracked branch or tag.

**Does the plugin need a repository of its own?**
No. A plugin can be one folder inside a larger repository. Give that folder as the plugin path when you submit.

**Will the rest of the repository be scanned?**
The directory reads and scans only the folder given as the plugin path.

**We renamed the plugin's folder. Can we update the path?**
Not on the existing submission. The repository and folder are fixed once you submit. Create a new submission to list the plugin from a different folder, and do the same for a different repository.

**Can we follow `release` instead of `main`?**
Yes. On the plugin's **Settings** tab, edit **Tracked branch or tag** and select **Save**. The directory scans the newest commit at the new location as a new version.

**Does switching take the plugin offline?**
A live version stays up through the change. More generally, the listing serves the last published version until a new one is published, even if the newly scanned version doesn't pass or is held for a reviewer.

**What happens to a publish request we already made?**
If it is still waiting when you change the branch or tag, the directory cancels it.

**Why can't we change the branch right now?**
One cause is that the plugin is with a reviewer. The tracked branch or tag can't be changed during that time.